# Code review: extra parameters in an Anthropic PHP SDK call

A pull request sends this Claude API request with the Anthropic PHP SDK:

```php
use Anthropic\RequestOptions;

$message = $client->messages->create(
    maxTokens: 1024,
    messages: [['role' => 'user', 'content' => 'Hello, Claude']],
    model: 'claude-opus-5-6',
    requestOptions: RequestOptions::with(
        extraBodyParams: ['maxTokens' => 2048],
        extraHeaders: [
            'anthropic-beta' => $betaName,
            'Authorization' => $authorization,
        ],
    ),
);
```

**Mechanism.** The choice of tool is sound: `extraQueryParams`, `extraBodyParams` and `extraHeaders` under `RequestOptions::with()` are how extra or undocumented values reach any endpoint. The details need work.

**Key spelling.** `maxTokens` is the PHP argument name. Keys in these arrays follow the API's spelling, so the key would be `max_tokens`.

**Collision with a documented parameter.** Once renamed, the key matches a documented body parameter, and the extra value takes its place: 2048 is sent, not 1024. The replacement is total, so for a parameter with nested values, all of them are replaced too. Here, writing `maxTokens: 2048` is simpler.

**Beta header.** Remove `anthropic-beta`. Betas belong in the `betas` parameter of a beta method.

**Authorization.** Ordinarily an `extraHeaders` entry overrides the header of the same name, including defaults set by the SDK. Certain headers are excepted. If this client obtains its token from a CLI sign-in or from Workload Identity Federation, the SDK writes `Authorization` itself, so the override can't be relied on.

**For the follow-up that adds query parameters.** Give each one a single home: pass it as a documented parameter or put it in `extraQueryParams`, never both.